`cache_control` marks where the Claude prompt cache is written. In a pre-warm request (one sent with `max_tokens: 0` ahead of real traffic), it belongs on the last block shared with the real request, meaning the system prompt or the tool definitions. It should not go on the placeholder user message. Top-level automatic caching is also the wrong choice, because it would key the cache to the placeholder.

```json
"system": [
  {"type": "text", "text": "<large shared prompt>", "cache_control": {"type": "ephemeral"}}
]
```